**Where contracts, litigation, management and supply chain fall in a diligence checklist**

Pending claims and litigation history, material customer, supplier and partnership contracts, intellectual property (IP) and its protection, regulatory compliance, employment agreements and non-competes, and the corporate structure and org chart are all legal questions. Management team assessment, organizational structure and key person risk, IT systems and infrastructure, supply chain and vendor dependencies, facilities and real estate, and insurance coverage are operational ones. That six-and-six split defines the Legal and Operational Due Diligence workstreams of dd-checklist, a skill in the private-equity plugin of Anthropic's anthropics/financial-services repository.